**`access_control.allow_cidrs` and `listen.trusted_proxies` with `gatewayInternalNetworks`**

`access_control.allow_cidrs` in a Claude apps gateway's configuration should hold the same blocks declared in Claude Code's `gatewayInternalNetworks` managed setting (v2.1.268 or later), which permits a gateway on public IPv4 space the organization owns. If a load balancer or ingress belongs in `listen.trusted_proxies`, list it there as well. Otherwise the gateway matches `allow_cidrs` against that frontend's own address rather than the developer's. Firewall or load balancer rules must also keep the gateway unreachable from outside the network.